**Can I trust the SDK method and API names I'm using for Zoom Video SDK on React Native, or should I double-check them before shipping?**

Double-check them. The preflight runbook for Video SDK React Native, part of the partner-built Zoom plugin for Claude in anthropics/knowledge-work-plugins, warns that SDK and API names can drift from one version to another. It says to validate the current names against the docs or raw-docs before release. The official docs it points to are https://developers.zoom.us/docs/video-sdk/react-native/ and https://marketplacefront.zoom.us/sdk/custom/reactnative/index.html. The raw docs it lists in the repo are at `raw-docs/developers.zoom.us/docs/video-sdk/react-native/` and `raw-docs/marketplacefront.zoom.us/sdk/video-sdk/reactnative/`.